**Design note: large automated jobs in Claude Code with the HIPAA configuration applied**

**Context.** Our Claude Enterprise organization has the HIPAA configuration applied, so Anthropic's Business Associate Agreement (BAA) covers Claude Code (local mode): the terminal and the Code tab of Claude Desktop. We want to run a large refactoring job with many subagents and few interruptions.

**Where the job runs.** It runs on a member's computer. Features that run a session in the cloud or control one remotely aren't available under the configuration. We therefore can't use Claude Code cloud sessions started from Claude Code on the web or Claude Desktop, Claude Code in the Claude mobile app, or Cowork in the cloud, which members start on the web or in the mobile app. We considered self-hosted environments, which run cloud sessions on our own infrastructure, but they are unavailable too.

**How the work is divided.** Dynamic workflows run many subagents from a script. The BAA covers them. They are off by default, so an Owner has to turn them on in Organization settings > Claude Code before the job can start.

**Approvals.** Bypass permissions mode lets Claude act with fewer approvals from the member. In the terminal and the Code tab it is covered, and members have it unless managed settings turn it off. Being covered only means that the BAA applies, so allowing the mode remains our decision.

**Memory.** Auto memory in Claude Code is available and covered, and so is project memory in Cowork. Memory isn't synced to the member's account. It stays on the member's computer until someone deletes it.

**Open items.** An Owner enables dynamic workflows, and we decide whether managed settings should turn off bypass permissions mode.